**Q: How would I describe a Claude skill that covers a whole process, like onboarding a customer, so its value is obvious?**

Name the process, list what it handles, then give trigger phrases. Anthropic's guide to building skills for Claude illustrates a "clear value proposition" with a sample for a service called PayFlow:

```
description: End-to-end customer onboarding workflow for PayFlow. Handles account creation, payment setup, and subscription management. Use when user says "onboard new customer", "set up subscription", or "create PayFlow account".
```

The opening sentence identifies the workflow as end-to-end. The middle one names three concrete pieces it takes care of: creating the account, setting up payment and managing the subscription. The last lists things a user might say that should bring the skill into play.